**Claude Tag: writing to Grid-shared channels from outside**

Claude Tag, which puts Claude in Slack, can't write to a channel shared across an Enterprise Grid when the request comes from a conversation outside that channel. The limit holds even if every workspace in the channel belongs to your one Claude organization, and even if Claude answers direct mentions inside that channel. Asking from another channel for a post in the Grid-shared one therefore gets a refusal. A channel that belongs to a single workspace is the target to use instead.